**Showing your own video in a React app built on the Zoom Video SDK for Web**

Displaying the local user's video takes three conditions: video is on, the media stream exists, and the current user's ID is known. Once they hold, the component runs `await stream.attachVideo(currentUserId, VideoQuality.Video_360P)` and places the result with `containerRef.current?.appendChild(element)`. Listing the three values as the dependency array `[isVideoOn, stream, currentUserId]` ties the work to a `useEffect`. This is the first of two effects in the "Complete React Pattern" given by the Zoom plugin's Video SDK Web reference; the other effect deals with remote participants.